**The `notifications` field of an MCP subscription acknowledgment**

The `notifications` field in a `notifications/subscriptions/acknowledged` message reports which part of the client's requested filter the Model Context Protocol (MCP) server agreed to honor. The filter is the list of event types the client named in its `subscriptions/listen` request (protocol version 2026-07-28). The field holds a subset of that filter, and notification types the server does not support are omitted. These `params` show a server accepting tool list changes for subscription 4:

```json
{
  "_meta": {
    "io.modelcontextprotocol/subscriptionId": 4
  },
  "notifications": {
    "toolsListChanged": true
  }
}
```